Lena administers Claude access for a tutoring company and wants all inference traffic in a Workspace tied to one profile. Her two candidates are the organization's default Workspace and another Workspace that already has an encryption key attached.

The relevant setting is `user_profile_id` in the Claude API's Update Workspace endpoint (`POST /v1/organizations/workspaces/{workspace_id}`). It attaches a user profile, which every inference request through the Workspace must then name. Two restrictions decide her choice. The default Workspace can't have a user profile, so the first candidate is ruled out. The field also can't be set on a Workspace whose External Key, its customer-managed encryption key, isn't bound to that user profile. The second candidate works only if its key is bound to the profile she wants.

Once set, the profile can't be replaced or removed.